**Looking for a save button that isn't needed**

Nadia, an Owner at a hotel chain on Claude Enterprise, adds three general managers so they can report on their teams' Claude usage. She picks groups for two of them, gets interrupted, and clicks "Close." The screen asks "Close without saving?", and she wonders what would be lost.

On the smart reports **Manage access** screen, each change is saved as soon as it is made and shows "Saved." The two managers with groups are already set up. The third is the cause: nothing is saved for a newly added person until a scope (a group, department, or cost center) is chosen.

The prompt appears when someone still has no scope or their last change couldn't be saved, and it explains that their access isn't saved. Nadia should select a scope for the third manager and confirm that "Saved" appears before closing.